**How the vulnerability detection agent lays out a threat model**

The Claude Cookbook recipe "The vulnerability detection agent", published April 22, 2026, builds a security pipeline in Python with the Claude Agent SDK and `claude-opus-4-7`. One stage is a multi-turn `ClaudeSDKClient` session that drafts a `THREAT_MODEL.md`, then refines it using the code owner's answers. The target is `canary`, a small C command-line demo with planted bugs. A real target requires authorization to assess the code.

Two tables in the sample refined model describe the attack surface and the risks. "Entry points & trust boundaries" records where data enters the program and where untrusted input meets code that acts on it:

```
| entry_point | description | trust_boundary | reachable_assets |
```

For `canary` it has five rows:

1. the `argv[1]` path
2. the first 4096 bytes of the file, dispatched on `buf[0]`
3. the `parse_alpha` payload (`A` prefix)
4. the `parse_bravo` payload (`B` prefix)
5. the `parse_charlie` payload (`C` prefix)

"Threats" records what can go wrong on those surfaces:

```
| id | threat | surface | asset | impact | likelihood |
```

Its rows run from T1 to T11. T1 through T5 describe specific code and point to lines, such as `canary.c:8-9` for the heap overflow, so a reviewer can check each claim.

The initial draft ended at T7. The refined version added four rows tagged "(new)": T8 for social-engineering delivery of a crafted file, T9 for file-association or handler registration, T10 for post-exploitation blast radius, and T11 for corpus/fuzzing exposure.